# True or false: five claims about Claude Fable 5.2 and Claude Mythos 5.2

**"Claude Mythos 5.1 can advise a Claude Fable 5.2 executor."** False. The advisor tool (beta) pairs an executor model with an advisor model that must match or exceed it in capability. With Claude Fable 5.2 or Claude Mythos 5.2 as executor, one of those same two models has to be the advisor. Naming anything else, Claude Fable 5.1 and Claude Mythos 5.1 included, gets a 400 `invalid_request_error`.

**"Using Claude Fable 5.2 as an advisor requires upgrading the executor."** False. All executor models accept an advisor whose `model` is `claude-fable-5-2`, so the current executor can remain.

**"Code that parses advice text may be affected by a Claude Fable 5.2 advisor."** True. That advisor's advice is returned in encrypted form, so check the advisor tool's result variants if your code reads the text.

**"Strict tool use works for every organization on these models."** False. The usual route to schema-valid JSON is `tool_choice: {"type": "auto"}` plus `strict: true`, or JSON outputs. Both are structured outputs features, and an organization with customer-managed encryption keys doesn't have them for Claude Fable 5.2 or Claude Mythos 5.2. Such an organization sends no `strict` field and validates tool input itself.

**"`claude-fable-5-2-fast` is a Microsoft Foundry model ID."** True. Claude in Microsoft Foundry gives fast mode that dedicated ID, for deployments hosted on Anthropic. Claude Fable 5.2 also has fast mode in Messages API requests on the Claude API and on both variants of Claude Models on Google Cloud, Anthropic managed and Google managed. Messages API requests to Claude Mythos 5.2 can use fast mode as well.